The Claude status page's request-based uptime calculation, announced by Anthropic on December 11, 2026, measures the share of requests that succeed and treats error types differently. Server errors are counted as failures, and that includes 529 errors. Client errors, meaning those with 4xx status codes, are excluded from the calculation, and that exclusion includes 429 errors.